Ticket prices just changed at a community theater, and the volunteer who maintains its box-office chatbot has edited the long system prompt. She is now hunting for a button or API call to wipe the old stored version before patrons log on.

No such control exists. With prompt caching on the Claude API, there is no way to clear the cache manually. Cached prefixes, meaning the opening portions of a prompt saved through `cache_control`, expire automatically after a minimum of 5 minutes of inactivity.

She can simply deploy the edited prompt. Cache keys are cryptographic hashes of the prompt up to the cache control point, so only an identical prompt can reach a given entry. Requests carrying the new prices won't match the old entry and will write their own. Once nothing uses the outdated prefix, it expires without any action.